**Second customer wants their own bucket. Can I point them at the first customer's workspace?**

We already set up one customer with their own Enterprise Frontier Safeguards bucket, and sending the new customer through the same workspace would save me some setup.

No. With Enterprise Frontier Safeguards (EFS), the workspace that serves a customer's own bucket is linked to that customer alone. It has that customer's bucket attached, plus their key if they chose to hold one, and you send that customer's traffic through it. Your second customer needs a workspace linked to them, with their bucket and any key attached, and their traffic goes through that workspace. Before routing anything, note that once a workspace uses a bucket, you can't delete its storage destination.